**Saving a full model ID with `/model`**

`/model` followed by a full model ID keeps the Claude Code terminal on one model version. Typing `/model <name>` directly switches the model and saves it as your default for new sessions. Saving the full ID addresses the case where a newer model replaces your pick. For example:

```text
/model claude-opus-5-5
```